An agent behaves one way on Hannah's laptop and another way on the CI runner. She suspects that settings files on each machine are being picked up.

In the Python Agent SDK, `setting_sources` in `ClaudeAgentOptions` controls which filesystem settings load. The default, `None`, loads all sources, except that only user and project sources load when the `skills` option is set. Passing an empty list disables user, project, and local settings.

```python
from claude_agent_sdk import ClaudeAgentOptions

options = ClaudeAgentOptions(setting_sources=[])
```

The empty list doesn't switch off everything. Endpoint-managed policy loads regardless of this option. Server-managed settings are fetched when the session authenticates with an organization credential on an eligible configuration. If differences between the two machines remain, Hannah should consider those two inputs.